**Q: Is it correct that the clinical-trial-protocol skill sets actual numeric targets for eligibility criteria and the visit schedule?**

Correct. The quality checklist for Step 2 (Protocol Foundation) of the skill in the anthropics/healthcare repository gives three ranges that Claude verifies before finalizing. The Schedule of Activities table should be comprehensive, with 20-30 rows and 12-20 columns. Inclusion criteria should number 10-15 detailed items and state specific values. Exclusion criteria should number 15-30 detailed items and cover all of the skill's categories, which range from prior therapy and active infections to concurrent medications and logistical issues.